A packaging plant's operations lead has an old scheduling program with no visible way to pull data out, and she asks whether a bot could simply log in, click through the screens and copy the numbers. In the seven-tier access ladder of the custom-connector skill, part of Anthropic's Claude for Manufacturing plugin, that idea is Tier 6: screen-level automation, also called RPA. The ladder names it only for completeness and recommends against it. Automation that drives a user interface breaks on any UI change, on any session timeout, and on anything that uses MFA (multi-factor authentication). It is also frequently prohibited by the vendor's terms of service. For this tier, the ladder lists the build cost as high and the maintenance as constant, and what the skill produces is a recommendation against it.